**Q: Has Anthropic ever put its own prompting advice in one place? I'd like something from the people who build Claude.**

Yes. Anthropic published "Best practices for prompt engineering for 2026" on claude.com on November 10, 2025. The article gathered prompting practices from the team behind Claude, including practical methods meant to improve results right away. It was organized by difficulty: it opened with simple core habits that a reader could use the same day, such as being explicit and giving context, and then moved up to advanced methods for complex projects, such as prefilling the response and chain of thought prompting. The listed reading time was 20 minutes.